**Synced plugins on Claude Code's Installed tab**

Synced plugins are plugins that come to Claude Code from your claude.ai account. In terminal sessions on Claude Code v2.1.273 or later, they are listed on the **Installed** tab of `/plugin`. That tab lets you enable or disable a synced plugin, unless your organization marked it as required. Removal works differently: you turn the plugin off on claude.ai.